**Should I pick a different Claude model for each batch so that every batch gets its own quota, and trickle them in slowly to avoid growth throttling?**

Neither tactic helps with the Message Batches API. Its rate limits are a separate set that is shared across all models, so switching models doesn't give you another quota. That set includes a requests per minute (RPM) limit to all API endpoints and a limit on how many batch requests, the individual parts of a Message Batch, can be in the processing queue at the same time.

The growth throttling you mention is the ramp limit, which caps how fast an organization's token usage on a model can grow. The Message Batches API isn't subject to ramp limits.